The Attentive MCP server, the Claude marketplace plugin that links an Attentive account to Claude and other AI assistants, includes these tools for automated journeys:

```
create_journey
create_journey_draft
add_journey_node
delete_journey_node
archive_journey
delete_journey
get_journey
```

Two of the names refer to journey nodes and one refers to a draft. Archiving and deleting a journey are listed as separate tools, `archive_journey` and `delete_journey`.